**Where the signing key can live for MCP Registry domain login**

Choosing between a DNS TXT record and a hosted verification file does not limit where your key is kept when you authenticate to the official MCP Registry, which is in preview. A key on disk can be Ed25519, which requires OpenSSL 3.0 or later, or ECDSA P-384. A cloud-held key can be an Ed25519 key in Google KMS or an ECDSA P-384 key in Azure Key Vault, selected with the `google-kms` or `azure-key-vault` subcommand. All four choices apply equally to `mcp-publisher login dns` and `mcp-publisher login http`.